After a spring gala, a new fundraiser at a scholarship fund has a stack of thank-you letters to write. Claude could help draft them, and the quickest route seems to be pasting in the spreadsheet of givers. He pauses, unsure whether he should.

Claude Academy has an example built on that same question, "Can I put our donor list into Claude?" It is called "Check your AI use policy with Claude". In it, a development associate has thank-you letters to write and takes care with donor information, so she asks before connecting any tools or sharing the list. The order of her steps is what the fundraiser can copy: the question comes first, ahead of any tool connection or sharing. He can find the example in the Claude for nonprofits collection, under "See Claude for Nonprofits in action".